# Questions about hosts, ports and identifiers in `inferenceIdpOidc`

In Claude Desktop on third-party (3P), `inferenceIdpOidc` (since version 2.7032.0) describes the OpenID Connect provider whose token the app sends as a Bearer credential. Several of its settings must line up with values held elsewhere.

**Do I need to fix the redirect port?** Only for a provider that demands an exact port match, such as Okta. Set the integer `redirectPort` and register `http://127.0.0.1:<port>/callback` there. Left unset, each sign-in uses a free loopback port, which is right for Entra ID since it accepts any of them.

**Can the redirect use `localhost`?** `redirectHost` takes `127.0.0.1` or `localhost`. Pick `localhost` only when the URI registered at your provider specifies it. With a fixed port, that registration is `http://localhost:<port>/callback`.

**What if the callback's referrer is a host other than the authorization URL's?** List it in `additionalRedirectReferrerHosts`, a space-separated string of extra hostnames accepted as the referrer. When the app rejects a callback for this reason, its log tells you which host to add.

**Can I enter a plain name or GUID as the AD FS `resource`?** No. This attribute, used only with `bearerTokenType` set to `access_token` and a provider that supports RFC 8707, must equal one of the relying-party trust's identifiers, and a scheme-less value is sent as `https://<value>`. Give the trust an `https://…` or `urn:…` identifier and use it.

**Can the token go straight to Amazon Bedrock?** Bedrock does not accept it. Point `inferenceBedrockBaseUrl` at a proxy that checks the token, and name your models in `inferenceModels`.